A developer who needs a fixed thinking budget on an earlier Claude model, where adaptive thinking isn't available, sets `budget_tokens` in a Claude API request whose thinking type is `"enabled"`. That combination is called extended thinking, and it is deprecated. The migration path replaces the `budget_tokens` request with one that relies on adaptive thinking plus effort.